# Troubleshooting: the Claude model you want isn't available after Agent Platform sign-in

**Applies to:** Claude Code configured with the login wizard for Google Cloud's Agent Platform, formerly Vertex AI.

**Symptom.** Sign-in finished, but the Claude model you planned to use isn't available in the location you chose.

**Possible cause.** Agent Platform does not offer the same Claude models everywhere. Availability varies across specific regions, multi-region locations and global endpoints, so the fix may be a move to a supported location or a change to a supported model.

**Fix.** Reopen the wizard from inside Claude Code:

```text
/setup-vertex
```

This command works at any time after you have signed in, and it can change your credentials, project, region or model pins. The wizard takes your project and region, verifies which Claude models the project can invoke, and lets you pin them. When you reach the pin step, it begins from the models that are currently pinned, so you can see and adjust the existing choice.

**Checking what was saved.** The wizard stores its result in the `env` block of your user settings file, which is why the setup needs no manually exported variables. The file's location depends on one environment variable:

| `CLAUDE_CONFIG_DIR` | File the wizard writes |
|---|---|
| Not set | `~/.claude/settings.json` |
| Set | `$CLAUDE_CONFIG_DIR/settings.json` |

If the new region or pins seem to be missing from `~/.claude/settings.json`, check whether `CLAUDE_CONFIG_DIR` is set and look in that directory.